**Q: Could a Claude Code user get around our MCP server policy by declaring a server in a subagent's frontmatter?**

The restrictions that govern MCP servers in the main session extend to servers declared in a subagent's `mcpServers` frontmatter. That covers the `--strict-mcp-config` and `--bare` flags, enterprise managed MCP configuration, and the `allowedMcpServers` and `deniedMcpServers` policies. If any of them blocks a server, Claude Code skips it and displays a warning that names the blocked servers. There is one exception: `--strict-mcp-config` leaves alone servers passed inline through `--agents` or the SDK `agents` option. Managed-settings restrictions have no such exception and apply to every subagent, however it was defined.